The datapack-builder skill in Anthropic's Investment Banking plugin gives Claude three format instructions for the Cash Flow Statement tab of a financial data pack workbook. First, link the tab to the income statement and the balance sheet where possible. Second, show the reconciliation of net income to operating cash flow. Third, label cash uses, meaning outflows, clearly against cash sources, meaning inflows.